The team behind a language-tutoring app has never turned on the Claude API's on-demand compaction beta. Their server condenses older lessons into a paragraph of its own and resends the recent turns with thinking blocks intact. They assume that compatibility rules about summaries concern only compaction users.

That assumption is wrong. On models with preserved thinking, such as Claude Fable 5.1, a prefix check tests each returned thinking block against the conversation it came from. Wherever that check runs, a client-written summary invalidates the thinking kept after it, whether or not on-demand compaction is in use.

The team can have the API write the summary (beta header `compact-2026-09-04`), which can keep the thinking valid. If they keep their own summarizer, they should strip `thinking` and `redacted_thinking` blocks from the kept turns, or send `prefix_mismatch_behavior: "drop_block"` (beta header `thinking-binding-controls-2026-08-01`) on every request containing those turns.